# The last `POST /v1/messages` request before a failed compaction

The session's last `POST /v1/messages` request before the failure is the one to find in the LLM gateway's logs when compaction fails in Claude Desktop on third-party (3P). Compaction shortens a conversation by summarizing it, and the response to that request shows why the summary failed. If it is a timeout, a `504`, or a `524`, a proxy or load balancer on the route closed the summary response before it finished.